**Can the Anthropic SDK's tool runner handle async tools?**

*I've always let the SDK's tool runner drive my tool use with Claude. I assumed I could add an async tool to it and be done. Which option turns that on?*

No option does, because the tool runner in the SDK has no support for async tools. Async tools are the Claude Platform feature that lets a slow tool run in the background while your code answers its call with a running result and delivers the final result later. To use them, write your own loop that calls the Messages API itself. You still use the SDK for the client, for example `anthropic.Anthropic()` in Python, but your code drives the requests. Also check that your model is one that supports async tools.